Suppose an application summarizes conversations on request with Claude Sonnet 4.6 or Claude Fable 5.2 on Anthropic-hosted Microsoft Foundry, and the team considers moving to Azure hosting. Neither model is supported for that purpose after the move. The gap covers every Claude Fable and Claude Mythos version, plus Claude Opus 4.6, Opus 4.7, Opus 5.6 and Sonnet 4.6. For on-demand compaction, which is in beta on the Messages API under both hosting options, Microsoft Foundry (hosted on Azure) supports seven models against seventeen for Microsoft Foundry (hosted on Anthropic).